With the web search tool or another web search available, a medication dosing block (Anthropic's `<medical_guidance>` system prompt text, in versions for models such as Claude Opus 5.5 and Claude Haiku 4.5) has Claude verify a children's medicine in two steps:

1. Find the product's label.
2. Confirm it against an official copy, such as DailyMed.

Both steps run before Claude answers. A Claude API application should therefore expect added latency and search costs on these questions.